A customer writes in overnight, and later a peak period suddenly sends far more queries than usual. Meeting the first case with people means staffing for continuous coverage, which can be hard and expensive, and meeting the second could mean recruiting and training extra agents. A chatbot built on Claude supports customers at all hours without fatigue and handles the surge without new staff. Anthropic calls these indicators "24/7 availability requirement" and "rapid scaling during peak periods."